**Q: I want my Claude Code plugin's manifest to describe the plugin properly, with who wrote it, where the code lives and so on. What fields does Anthropic's advanced example fill in?**

The `plugin.json` of the enterprise-devops sample, in the plugin-structure skill of plugin-dev (anthropics/claude-plugins-official), shows `name`, `version`, `description`, `author`, `homepage`, `repository`, `license` and a `keywords` array. Two fields are objects: `author` has `name`, `email` and `url`, and `repository` has `type` and `url`. An excerpt:

```json
"name": "enterprise-devops",
"version": "2.3.1",
"author": {
  "name": "DevOps Platform Team",
  "email": "devops-platform@company.com",
  "url": "https://company.com/teams/devops"
},
"homepage": "https://docs.company.com/plugins/devops",
"repository": {
  "type": "git",
  "url": "https://github.com/company/devops-plugin.git"
},
"license": "Apache-2.0"
```

Its keywords include "devops", "ci-cd", "kubernetes" and "terraform".